Fewer tool calls per response in a long agent loop, after moving from an earlier model, can be a known trait of the new model. It shows up most when the reads that come next are implied and not stated, as in computer use, custom coding agents, or harnesses built on bash and text editor tools. The model that may behave this way is Claude Fable 5.1. The remedy is a prompt instruction to batch independent tool calls. Applications that use standard function calling with Claude Fable 5.1 are unaffected.